**Q: All I have is the name of our Foundry resource. Is that enough for self-hosted Claude Managed Agents to find the endpoint, or must I build the URL?**

The name is enough for the address. With the `foundry` provider, put it in `inference.foundry.resource` (`CMA_INFERENCE__FOUNDRY__RESOURCE`), and calls go to this URL by default:

```
https://<resource>.services.ai.azure.com/anthropic
```

A full URL is needed only to reach the resource at another address, such as a proxy. In that case, set `inference.foundry.base_url` (`CMA_INFERENCE__FOUNDRY__BASE_URL`) to a URL that ends in `/anthropic`. The two settings are alternatives: set one or the other, not both. If you later move to a base URL, remove the resource name.